# Worked example: generating the `test-generator` agent

The plugin-dev plugin in the GitHub repository anthropics/claude-plugins-official has an agent-development skill, which includes the AI-Assisted Agent Generation Template. In that workflow a developer describes an agent, Claude returns JSON with the fields `identifier`, `whenToUse` and `systemPrompt`, and the developer converts the JSON into a Markdown agent file. The template's second example builds an agent that writes unit tests.

**The request:**

```
Create an agent that generates unit tests for code. It should analyze existing code and create comprehensive test suites following project conventions.
```

**The sample result.** The identifier is `test-generator`, so the file is saved as `agents/test-generator.md`. The `whenToUse` text, which becomes the file's `description`, lists two typical triggers: proactive test generation after the assistant writes new functions, and an explicit user request for tests on a specific module.

**The process in the system prompt** has five steps:

1. Read target code
2. Identify testable units (functions, classes, methods)
3. Design test cases (inputs, expected outputs, edge cases)
4. Generate tests following project patterns
5. Add assertions and error cases

**Responsibilities and output.** The agent is instructed to cover happy paths and edge cases, follow the project's testing conventions and ensure high code coverage. It must deliver complete test files that have a test suite structure, setup/teardown if needed, descriptive test names and comprehensive assertions.

**The check afterward.** The template says to always validate a generated agent. The structural check is a script, run with the new file's path in place of `agents/your-agent.md`:

```bash
./scripts/validate-agent.sh agents/your-agent.md
```

A second check confirms that triggering works, by testing the agent with realistic invocation phrasings.